**Is JPMorganChase's use of Claude limited to its software developers?**

No. In an article dated November 9, 2026, titled "JPMorganChase expands Claude Code to more employees across the firm," Anthropic announced that JPMorganChase was rolling out Claude across the firm, and that the rollout reached more employees beyond engineers. Claude Code was part of that expansion. Anthropic's examples of the wider group included product teams and teams that used Claude Code for risk and controls assessments and for program planning.